Links for Enterprise Frontier Safeguards (EFS) or zero data retention (ZDR) on Amazon Bedrock begin in AWS, so the standard steps in Anthropic's Verification Portal don't apply. Three cases have three starting points. EFS follows the procedure titled "Enterprise Frontier Safeguards on Amazon Bedrock". ZDR for your end customers follows "Set up ZDR for your end customers". ZDR for your company's own use begins with asking your Anthropic account team how to start.